Adding, editing and getting an applet are the actions in the tool names `add_applet`, `edit_applet` and `get_applet`. For components, the names are `add_components`, `move_component` and `get_note_components`, and a UI spec appears in `get_ui_spec`. That makes seven tools in total across applets, components and the UI spec, all found in the Claude marketplace tool list for Jetpost, a plugin for passing notes among a user, teammates and AI agents.